**Timeline of one `/kb-article` run**

The `/kb-article` skill, part of the customer-support plugin in Anthropic's anthropics/knowledge-work-plugins repository, gives Claude a four-step workflow for producing a knowledge base article.

**Step 1: Understand the Source Material.** Claude parses the input for five answers. What was the problem? What was the solution? Who does this affect, in terms of user type, plan level or configuration? How common is it, one-off or recurring? And which article type fits best, out of how-to, troubleshooting, FAQ, known issue and reference?

**Step 2: Draft the Article.** The template for the chosen type applies here, along with the skill's formatting rules. Code blocks hold commands, API calls, error messages and configuration values, while tables hold comparisons, options or reference data. Callouts carry warnings, tips and important caveats. Steps that happen in order are numbered, and items with no order are bulleted. UI element names, key terms and emphasis are bolded, and H2 and H3 headers keep the text scannable. No paragraph should run past 2-4 sentences, and since the rule is one idea per section, a section on two topics is split.

**Step 3: Generate the Article.** The finished draft is presented together with its metadata.

**Step 4: Offer Next Steps.** The skill supplies four offers. Claude can ask whether to check the connected knowledge base for a similar article or whether to adjust the technical depth for a different audience. It can propose a companion article, for example a how-to alongside a troubleshooting guide. It can also offer an internal-only version with additional technical detail.